**Q: Every Azure compute service has the instance metadata endpoint, right? I'm about to hardcode it in a Function that calls Claude.**

Don't. The Azure Instance Metadata Service (IMDS) is not reachable from Functions, App Service or Container Apps. To get the Microsoft Entra token for Claude API federation on those three platforms, attach a managed identity and build the request from two environment variables:

- **URL:** the value of `IDENTITY_ENDPOINT`
- **Header:** `X-IDENTITY-HEADER`, set to the value of `IDENTITY_HEADER`
- **Version:** `api-version=2019-08-01`

Note the naming: `IDENTITY_HEADER` is the variable you read, while `X-IDENTITY-HEADER` is the HTTP header you send. The response gives you the Entra-issued JWT for your managed identity, which you then exchange with Anthropic for an access token.